**`listen.trusted_proxies` in Claude apps gateway**

`listen.trusted_proxies` in `gateway.yaml` lists the source ranges of whatever fronts Claude apps gateway. The gateway honors `X-Forwarded-For` only if the TCP peer falls within this list, and it then walks the chain past the trusted hops. As a result, per-IP sign-in rate limits and audit events record developer IPs, not the load balancer's.

```yaml
listen:
  trusted_proxies: [<your-alb-subnet-cidrs>]
```

The AWS example uses the CIDRs of the internal Application Load Balancer's subnets. Every host in those subnets becomes a trusted proxy, so keep your corporate CIDR from overlapping them and don't share them with untrusted workloads.